**Troubleshooting: `validate_document` reports problems in a compiled ruleset**

*Applies to the Python notebook in the Claude Cookbook guide "Content policy enforcement with Claude", where Claude compiles policy prose into JSON rules and `validate_document(doc, schema, context_schema)` checks them statically.*

**`unknown field 'creative_has_disclamer'`.** The rule names a field that the extraction schema lacks, which makes it an invented field. The message lists the available names.

**`'liquor' not in enum for 'ad_category'`.** The value falls outside the field's allowed set, which includes `alcohol`.

**`unknown field 'state'` in a `when`.** `state` is a context key that describes placement. Context is readable in `scope`, the part that says where a rule applies, but `when` describes the violation and reads content fields only.

**Resolution.** During a live compile these exact messages are sent back to Claude for correction:

```python
for round_no in range(max_repair_rounds + 1):
    doc = _parse_json_reply(claude_reply(messages))
    problems = validate_document(doc, schema, context_schema)
    if not problems:
        return doc, attempts
    messages += [assistant(reply), user("Fix ONLY these problems: " + json.dumps(problems))]
```

**Only round 0 appears.** The first output passed validation and needed no repair. The run published on August 13, 2026 ended this way, printing `round 0: clean` and yielding 22 rules, 6 derived fields and 2 uncompilable clauses from a synthetic ad policy that is not compliance guidance.

**There are more rules than clauses.** This is expected, since a clause with several requirements is split. In that run, alcohol clause 1.1 yielded `1.1a_alcohol_targeting_21`, `1.1b_alcohol_responsible_message` and `1.1c_alcohol_no_under_25`, with a letter added to the clause number for each requirement.